**Decision guide: does an Acme Insurance claim reach pricing? (desk_agent eval)**

In the desk_agent eval from Anthropic's claude-cookbooks repository, the policy manual of the fictional Acme Insurance sends a live-call settlement through steps 9.1 (coverage in force), 9.2 (exclusions) and 9.3 (which coverage responds) before 9.4 (adjusted repair cost) and 9.5 (total loss test). Each of the first three can produce the verdict DENY.

**1. Was coverage in force on the date of loss?**
- The loss must fall on or after policy inception.
- After a lapse, a loss on or after the lapse date and before the reinstatement date is excluded under EXCL-07. From the reinstatement date onward, it is covered.
- An endorsement counts only when its effective date is on or before the date of loss.
- If coverage was not in force, the verdict is DENY.

**2. Does an exclusion reach the whole loss?**
- A named excluded driver falls under EXCL-03, whatever that person's relationship or permission.
- EXCL-08 never applies to a family member living at the named insured's address. It does apply to family living elsewhere and to people who are not family.
- EXCL-05 drops away when endorsement END-CU-22 is on the policy.
- EXCL-04 and EXCL-10 only remove or limit individual estimate lines.
- If an exclusion reaches the whole loss, the verdict is DENY.

**3. Does the policy carry the coverage that responds?**
- The cause of loss is classified under manual parts 1.1 or 1.2, and a parked vehicle struck by another vehicle counts as Collision.
- If the policy lacks the responding coverage, the verdict is DENY.
- Otherwise, that coverage's deductible is the one subtracted later, in step 9.6.

A claim that clears all three questions moves on to step 9.4.